# How to make Cowork send metadata-only OpenTelemetry events

On Team and Enterprise plans, Cowork can export events to your OpenTelemetry collector without prompt text, response text, or tool inputs. Two settings govern that content: the organization's **Content capture** checkboxes and the per-device `otlpContentCapture` key. Use both, and keep Claude Desktop current.

**1. Save an empty selection.** This step applies if your organization's settings show the checkboxes, and it needs a role that can change **Data and privacy** settings, such as Owner. Open **Organization settings > Data and privacy**, clear each **Content capture** checkbox, and save. If your organization has never saved a selection or has none saved now, click **Save with none selected** instead. New chats, and new Cowork sessions that follow the checkboxes, then carry no content. Chats and sessions that began earlier can go on carrying content for longer.

**2. Deploy the key as an empty list.** With your device management tool, set `otlpContentCapture` on every device to these two characters:

```
[]
```

Do not use an empty string, which Claude Desktop treats as an unset key. Cowork sessions that run on a device with `[]` carry no content. The new value applies once Claude Desktop restarts, and it never reaches a Cowork session that is already running in the cloud.

**3. Update Claude Desktop.** Version 1.26832.0 and later honor both the checkboxes and the key, so hold every device at that version or above. A device on a version older than 1.15962.0 ignores both settings and can send content.